Halving the token bill for Claude Opus 4.7 is possible by routing requests through the Batch API, which takes 50% off both input and output. Consider a job with 4 million input tokens and 2 million output tokens. At the base rates of $5 per million input tokens and $25 per million output tokens, it costs $20 plus $50, or $70. Submitted as Batch API requests, the same token counts come to $35.